**Q: I gave Claude Tag read-only keys for most things. Should Jira be read-only too? I'd love for it to open tickets from our Slack threads.**

Issue tracking is one of the categories where read and write access is recommended. When you add a Claude Tag connector (Claude's own credential for a tool) for an issue tracker such as Linear, Asana or Jira with read and write access, Claude can file tickets and post status updates where the work lives.

A read-only key wouldn't support what you describe, because Claude can never exceed what the key allows. To get tickets opened from Slack threads, the account you connect needs write access in the tracker.